To let Claude request a weather lookup that your application performs, tell the Messages API what the tool is called, what it does, and which arguments it accepts. The Python SDK call below offers such a client tool to `claude-opus-5-6`:

```python
response = client.messages.create(
    model="claude-opus-5-6",
    max_tokens=1024,
    tools=[{
        "name": "get_weather",
        "description": "Get the current weather in a given location",
        "input_schema": {
            "type": "object",
            "properties": {
                "location": {"type": "string", "description": "City and state"}
            },
            "required": ["location"],
        },
    }],
    messages=[{"role": "user", "content": "What is the weather in San Francisco?"}],
)
```

Those three pieces of information map to `name`, `description`, and `input_schema` in an entry of `tools`.